*There's a gap in my traces between a script making a call and the call starting. What should I check? Claude Managed Agents with async tools.*

The server is allowed to hold a script's call in this beta (header `managed-agents-2026-04-01`). Look at what else was happening during the gap:

- other calls were running or waiting on you
- the agent was responding
- the agent was listing the thread's scripts or ending one of them

Any of these can delay the call.

A rate limit on your organization's sessions looks different. The server retries the call later by itself, and until that retry the thread does nothing else, so the gap covers the whole thread and not only that call.